**Q: I assumed invites to our Claude organization stay open until someone clicks them. One went to the wrong person. How long does it last, and can I cancel it?**

Admin API organization invites expire after 21 days, so one sent on 2026-08-26 expires on 2026-09-16. You don't need to wait: `client.beta.organization.invites.delete()` revokes a pending invite.

To find it, list the invites. In the Anthropic Python SDK (`anthropic>=1.1.0`), `invites.list()` returns every invite in the organization with its status:

```python
for inv in client.beta.organization.invites.list(limit=100):
    print(inv.email, inv.role, inv.status, f"{inv.invited_at:%Y-%m-%d}")
```

Each entry shows the recipient's email, the role they would receive, the status, and when it was sent. The client needs admin credentials, such as an Admin API key or an `org:admin` OAuth token.